# How to prepare a Claude Code plugin manifest for Anthropic's directory

When you submit a Claude Code plugin, Anthropic's directory builds its listing partly from `.claude-plugin/plugin.json`. These steps cover the listing fields and two fields that often sit near them.

1. **Add the five listing fields.** Point `icon` at an image file inside the plugin, and give each of the four URL fields an `https://` address. Claude Code ignores all five at load time.

```json
{
  "name": "deploy-tools",
  "version": "1.2.0",
  "icon": "./logo.png",
  "documentationUrl": "https://example.com/docs",
  "supportUrl": "https://example.com/support",
  "privacyPolicyUrl": "https://example.com/privacy",
  "termsOfServiceUrl": "https://example.com/terms",
  "metadata": { "catalogId": "cat-123" }
}
```

2. **Leave them out of the marketplace entry.** They belong in `plugin.json` only, and `claude plugin validate` flags each as an unknown field when it finds one in an entry.

3. **Validate on Claude Code v2.1.281 or later.** From that version on, the five fields aren't reported as unknown in `plugin.json`. Older versions emit one `Unknown field` warning for each, and with `--strict` the run fails.

4. **Keep your own data in `metadata`.** It is a free-form object meant for things like catalog or entitlement fields. Claude Code never reads it, so it is no place for anything meant to configure Claude Code.

5. **Decide whether to set `version`.** The string isn't checked against semver. Once it is set, the plugin is pinned to that version until you change the value. The pin doesn't apply in three cases: a plugin with a `command` source, a plugin from a marketplace hosted on claude.ai, and a plugin loaded in place from a marketplace that was added from a local path.